**Abstract class errors when building a Zoom Video SDK app on Windows**

A C++ build against the Zoom Video SDK for Windows can fail with abstract class errors. According to the Zoom plugin's `video-sdk/windows` skill, the cause is that some virtual methods have been left without implementations. Developers facing this error are pointed to a document describing every one of the SDK's 80+ callback methods, which the skill calls Delegate Methods and keeps at `references/delegate-methods.md`. The Zoom plugin is partner-built and lives in anthropics/knowledge-work-plugins.